An administrator may want Claude Code's `/model` picker to show only some of the models found at a gateway's `/v1/models` endpoint once `CLAUDE_CODE_ENABLE_GATEWAY_MODEL_DISCOVERY` is `1` and `ANTHROPIC_BASE_URL` targets an Anthropic-compatible gateway. The tool for that is the `availableModels` allowlist, distributed by MDM or in a managed settings file. Organizations that also run server-managed settings should put the list in those too, because they can take precedence; confirm where it applies before doing so.